**Q: Hi all! I'm building a little C# demo where visitors try Claude on a PDF, and each upload only needs to last about a day. Is there a setting for that?**

Yes. The Claude Files API takes an expiry at upload through `ExpiresInSeconds`, and 86400 is one day. With the Anthropic C# SDK 12.41.0 or later and no beta header:

```csharp
using System.IO;
using Anthropic;
using Anthropic.Core;
using Anthropic.Models.Files;

AnthropicClient client = new();

FileMetadata temporary = await client.Files.Upload(new FileUploadParams
{
    File = new BinaryContent
    {
        Stream = File.OpenRead("doc.pdf"),
        FileName = "doc.pdf",
        ContentType = new("application/pdf"),
    },
    ExpiresInSeconds = 86400,
});
```

The value can't be changed later, and messages that reference the file fail once it expires. Expiry is not a guaranteed-deletion control. Before relying on it for data handling, read the File expiration section at `https://platform.claude.com/docs/en/build-with-claude/files.md`.